**`ANTHROPIC_GOOGLE_CLOUD_WORKSPACE_ID` and `ANTHROPIC_GOOGLE_CLOUD_BASE_URL`**

`ANTHROPIC_GOOGLE_CLOUD_WORKSPACE_ID` supplies the workspace ID to the beta SDK client for Claude Models on Google Cloud (Anthropic managed). If the ID is unset, the client raises an error for routes that need a workspace, unless a base URL has been set. `ANTHROPIC_GOOGLE_CLOUD_BASE_URL` supplies that base URL. When it is left empty, the client derives the URL from the project, location and workspace ID.

```bash
export ANTHROPIC_GOOGLE_CLOUD_WORKSPACE_ID="wrkspc_01AbCdEf23GhIj"
```